For a number that tracks Claude's reasoning as it happens, a streaming client on the Claude API looks inside the `delta` of each `content_block_delta` event. A delta of type `thinking_delta` can look like this, with empty text and a token estimate:

```json
{"type":"thinking_delta","thinking":"","estimated_tokens":150}
```

The third key is a beta addition that a request opts into. What adds `estimated_tokens` to these events is the beta header `thinking-token-count-2026-05-13`.